**I've used CRM integrations before. What does Attio's Claude integration offer for reading and writing records, by tool name?**

The Attio listing in the Claude marketplace names seven tools that deal with records and attributes. Three have names for writing: `create-record`, `update-record` and `upsert-record` ("upsert" being the usual term for an operation that updates or inserts). Three have names for retrieval: `get-records-by-ids`, `list-records` and `search-records`. The seventh, `list-attribute-definitions`, concerns attributes instead of the records themselves. The listing gives these as names only, alongside its summary that you can search, manage and update your Attio CRM from Claude.